Tool confirmation, your go-ahead for a tool call, can hold up a custom tool in Claude Managed Agents (beta) on a self-hosted sandbox. While a call needs that confirmation, the session stays `idle` and reports the stop reason `requires_action`. From the outside, the call looks as though it never returns. The same state also appears when no worker or client serves the tool, so check that possibility if no confirmation is outstanding.